**A detour to Claude Sonnet 5.5 in the middle of a conversation**

Say three turns run on Claude Sonnet 5.6, the fourth goes to Claude Sonnet 5.5, and the fifth comes back. On turn four, the API removes the Claude Sonnet 5.6 thinking blocks from the request, as it does for every other model apart from Claude Opus 5.6. On turn five, Claude Sonnet 5.6 can read its earlier reasoning if the blocks are still being sent. The practice that makes this work is to keep sending the full history.